**A tool list that mirrors every endpoint gets crowded**

It is tempting to write one Claude API tool per action, ending up with neighbors such as `create_pr`, `review_pr` and `merge_pr`. The recommended design points the other way, because a smaller number of more capable tools leaves Claude less ambiguity when selecting and an easier set of tools to find its way through. Group the related operations into one tool, and let Claude choose the operation through an `action` parameter. This practice is called consolidating related operations.